**Q: If I tell Claude to pause scheduled posts before a week off, what exactly stops?**

The routines belonging to that channel. In Claude Tag (Claude in Slack), a routine is standing work that posts on a schedule. When you write this line in an `@Claude` message in your own channel, the pause covers the routines set up there:

```text
Pause this channel's scheduled posts until I say I'm back.
```

Typical examples are a Friday digest of what closed and what's still open, and a Monday sweep of commitments you haven't finished. Pausing them means those posts don't stack up unread during your absence. Anyone in the channel can switch a routine back on early, and you can ask Claude to resume them all when you return.